A QA team lets Claude click through their hotel-booking website each night, checking that the calendar and checkout screens still work. The job runs on Claude Haiku 4.5 in two places, the Claude API and Amazon Bedrock, and both are due for an upgrade.

Operating a screen this way is computer use, and its tool declaration changes with Claude Haiku 5.5. Messages API requests that declare `computer_20250124` should replace it with the `computer_toolset_20260801` toolset.

Amazon Bedrock offers one more choice: there, `computer_20251124` also works with Claude Haiku 5.5. That exception is stated for Bedrock, so the Claude API copy of the job should use `computer_toolset_20260801`. A team that wants a single configuration for both deployments can adopt the toolset in each, alongside the correct model ID for that platform.